A chief marketing officer watches pages bounce between authors and reviewers and asks how getting content right the first time would change launch dates. She wants a mechanism and a number.

Anthropic's case study on Gradial, the AI platform for enterprise marketing execution, supplies both. With Claude, Gradial delivers higher first-pass accuracy, meaning content is correct on the first attempt. Such content passes governance checks faster, which translates to higher throughput and 90%+ faster time-to-live for campaigns. The case study also reports one specific result: campaign execution time was 90% faster for one technology customer with Gradial using Claude Opus 4.7. It describes the gains as compounding, since an improvement in Claude's output quality at any layer of Gradial's pipeline benefits every downstream job.